**Is thinking-block compatibility symmetric? Claude Fable 5.2 picked up my Claude Fable 5.1 conversation fine, so I assume the reverse works.**

It runs one way only. Claude Fable 5.2 (`claude-fable-5-2`) reads thinking blocks from earlier models on the Claude API and, where offered, on Google Cloud Vertex AI, which explains why your handoff worked. No model released before Claude Fable 5.2 reads the thinking blocks it produces, and that includes its direct predecessor, Claude Fable 5.1. This is one of the breaking changes in the 5.2 release. Once Claude Fable 5.2 has taken turns in a conversation, an earlier model that continues it cannot read the thinking from those turns.